A clinical researcher named Tomás has never used an AI tool for anything beyond a quick spelling check. His postdoc, who writes analysis code all day, keeps recommending an AI course, and Tomás assumes it will be pitched at programmers and lose him in the first ten minutes.

The course in question is AI Fluency for Scientists (beta) on Claude Academy, and Tomás is squarely in its audience. It is written for working scientists in the life sciences, whether their work happens at the bench, at a computer or in a clinical setting. No prior AI experience is required. That means Tomás, his computational postdoc and the lab's bench technician can all take the same course, even though they come to it with very different backgrounds.